The tech lead of a small mobile team likes the plans Claude Code drafts before making changes. She has been copying them by hand from her home folder into the repository so teammates can read them.

Claude Code's `plansDirectory` setting removes that step. It chooses where the plan files written in plan mode are stored. The key is unset by default, which sends plans to `~/.claude/plans`. Its value is a string path that Claude Code resolves relative to the project root, so this entry puts plans in a `plans` folder inside the project:

```json
{
  "plansDirectory": "./plans"
}
```

Any settings file accepts the key: user (`~/.claude/settings.json`), project (`.claude/settings.json`), local (`.claude/settings.local.json`) or managed settings. The path has to stay inside the project root, or Claude Code uses `~/.claude/plans` instead.